**Naming a backup model**

A TypeScript Agent SDK application can prepare for the primary model failing by naming another model to take over. Several backups are possible, written as one string with commas between the names rather than as an array, since the value is typed `string`. The value stays `undefined` unless you provide it. In the `query()` options, this setting is called `fallbackModel`.